**Got a null error reading the token after a threaded response stopped early. Both beta headers were set, so shouldn't there always be one?**

There is no such guarantee. On the Claude API, a response on a message thread might not get a resumption token, even when the request enables Resumable Messages (beta) and carries both `message-threads-2026-08-12` and `resumption-2026-10-08`.

A resuming continue request on a thread consists of empty `messages` plus the token, so check that the token exists before building one. Give the missing-token case its own branch, following the Resumable Messages guidance for a response that has no token. If that turn ended with no complete block and you don't resume it, keep its `assistant` message with empty `content` in your copy of the conversation.